**`--max-turns`, `--max-budget-usd` and spend limits in Claude Code**

`--max-turns` and `--max-budget-usd`, used with `-p`, are deterministic controls on how much Claude Code spends: the user configures them and the limit isn't left to the model. A spend limit that the user has set is deterministic as well. The effort level and Claude's own pace also affect spending, but they are non-deterministic, which means Claude decides.